**Q: I've been editing video for years and I'm curious about HeyGen's HyperFrames plugin for Claude. My understanding is that it goes past animation and also handles things like captions and narration. Is that right?**

Yes, according to HeyGen's listing in the Claude plugin marketplace. HeyGen says the HyperFrames plugin covers compositions, GSAP and runtime adapter animations, captions, voiceovers, audio-reactive visuals, and website-to-video capture for HyperFrames. Captions and voiceovers are both named in that list, so the narration you have in mind is included. Animation appears in two forms, GSAP animations and runtime adapter animations. The remaining items are compositions, visuals that react to audio, and capturing a website as video. HeyGen's short description of the plugin as a whole is "Write HTML, render video."